Formal review queue is one of three supervision styles that a professor can choose when setting up Anthropic's legal-clinic plugin for a law school clinic. Under it, student output that is client-facing or court-bound goes into a queue. The professor reviews the item and approves or edits it, and only then does it release. Every approval is logged. Choosing this style in the cold-start interview turns on the `supervisor-review-queue` skill.